**Q: I work in recruiting, not sales. Is the Lusha plugin for Claude meant for people like me, and which products does Lusha compare itself with?**

Recruiting is one of the audiences Lusha names. Its Claude marketplace listing says Lusha is built for sales, marketing, RevOps (revenue operations) and recruiting. On competitors, the listing calls Lusha "A modern alternative to Apollo, ZoomInfo, Clay, RocketReach, Clearbit and Cognism." That comparison with six products is Lusha's own positioning. The plugin finds people by title, seniority, department and location, and it looks up their emails and phone numbers.